**Agents**, in the sidebar of the console on a self-hosted Claude Managed Agents server, is where a run from the browser begins:

1. Click **Create agent**, select a starting point such as **Blank agent**, enter a name, and click **Create agent** again.
2. On the agent's page, click **Start session**, select an environment, and click **Create session**.
3. Send a message from the box at the bottom of the session's page.

The page updates as the agent works.